Two instruction files were committed to a parking-payment app's GitHub repository, and the agent working on the code shows no sign of knowing either. One sits directly in the instructions folder, and the other was filed under a category for tidiness:

```
.claude/skills/SKILL.md
.claude/skills/tools/code-review/SKILL.md
```

Claude Managed Agents discovers repository skills only at `.claude/skills/<skill-name>/`, one directory level deep at the repository root. The first file has no skill directory of its own, and the second is nested a level too far, so the scan finds neither. Both are found after a move:

```
.claude/skills/refund-rules/SKILL.md
.claude/skills/code-review/SKILL.md
```

Because the scan runs once, at session start, the developer pushes the change and starts a new session. That session mounts the repository through a `github_repository` resource and runs on a cloud sandbox, since self-hosted sandboxes can't load repository skills.